# Worked example: a `wag` credential for a server that requires an account identifier

A team runs a ticket-triage agent in Claude Managed Agents and has access to workload authorization grants (WAG), the Claude API beta that lets an agent call an OAuth-protected MCP server as itself. The team holds several accounts on the ticket server, which requires them to say which one is meant.

They begin with a vault to hold the credential, created with the Python SDK through an API client named `client`:

```python
vault = client.beta.vaults.create(display_name="Service accounts")
print(vault.id)
```

Next they choose field values. `type` is `wag`, and `mcp_server_url` is the `https` URL declared on the agent. Both `scope` and `aud_tenant` are optional. Here `aud_tenant`, the identifier of their account on the authorization server, is needed, and its value is `acme-prod`. The fields can't be changed after creation, so a wrong value would force them to replace the credential.

The printed vault ID goes into the path of the POST request, which is authenticated here with a token from CLI sign-in:

```bash
curl --fail-with-body -sS \
  https://api.anthropic.com/v1/vaults/vlt_011CZkZDLs7fYzm1hXNPeRjv/credentials \
  -H "Authorization: Bearer $(ant auth print-credentials --access-token)" \
  -H "anthropic-version: 2026-10-21" \
  -H "anthropic-beta: managed-agents-2026-04-01" \
  -H "content-type: application/json" \
  -d '{
    "display_name": "Tickets",
    "auth": {
      "type": "wag",
      "mcp_server_url": "https://mcp.example.com/mcp",
      "scope": "tickets:read",
      "aud_tenant": "acme-prod"
    }
  }'
```

That completes two of the five setup steps. For the remaining three, the team copies `issuer`, the URL identifying their organization, from the response's `auth` object, registers it with the ticket server's authorization server, and references the vault when creating a session, as with any other vault.